**A server error that can cost you a working customer link**

Refused customer-billed requests can trace back to an OAuth step rather than to the requests themselves. If a linked customer recently approved a different set of scopes and your code exchange got a 5xx response, their previous connection may no longer exist. The refusals continue up to the point where another exchange goes through. In Linked billing, the Claude Platform beta that charges Claude API usage to a customer's Claude organization, this is the risk attached to a change of scopes.